Claude Opus 5.5 is cheaper to run than Claude Opus 5, according to the page for Anthropic's on-demand webinar "Opus 5.5 for Work." Anthropic puts the difference at about 40% less. The figure is approximate, and it comes with a stated scope: it applies to typical workloads billed by token, a category in which Anthropic includes usage credits. The same page presents Opus 5.5 as Anthropic's most capable Opus model for everyday work.